**We run Ping for identity. Can our people sign in to Claude with it, or is that limited to the biggest plan?**

Ping Identity works as the identity provider for Claude single sign-on (SSO), and Enterprise is only one of the eligible organization types. Claude Team plans, Enterprise plans, and Console organizations can all use it. Two Ping products are covered: PingOne and PingFederate. A Console organization needs a parent organization before SSO can be set up. One difference between plans shows up later, in provisioning. SCIM provisioning is offered only on Enterprise plans and eligible Console organizations, while a Team plan can use JIT provisioning instead.